**Our harness rewrote some early messages while a chat was still on Claude Opus 5. I assume all that old reasoning becomes invalid once we migrate the chat to Claude Fable 5.1?**

It stays valid. On the Claude API, Claude Fable 5.1 runs a prefix check: it verifies that the conversation before a replayed `thinking` block is unchanged, using a conversation record tied to that block. A block produced by an older model such as Claude Opus 5 carries no such record for Claude Fable 5.1 to compare, so an edit placed before it invalidates nothing. The exposure begins after the migration: the conversation can only break on turns that Claude Fable 5.1 itself produces from that point on.